**Seeing which plugin marketplaces Claude Code has configured**

To check which marketplaces you have added to Claude Code and the origin of each, run the `list` subcommand of `claude plugin marketplace` in your shell. An empty setup produces the line `No marketplaces configured`. Otherwise the output carries the heading `Configured marketplaces:`, and each marketplace gets its own `Source:` line.

```bash
claude plugin marketplace list
```